**Keeping subagents and compaction on the session's model**

Subagents, forks, compaction and `/recap` stay on the session's model in Claude Code 2.1.330 even when Claude runs a skill that names its own model. The rule covers skills with a `model` setting, apart from `context: fork` skills. A second change in that release concerns aliases: short names such as `haiku` or `sonnet` became valid values in the `model` field of prompt hooks.